Three steps give a Python program automatic tool calling with the Anthropic Python SDK: decorate a function, build a runner, and iterate. The decorator is `@beta_tool`, and the runner comes from the beta method `client.beta.messages.tool_runner`, which is passed `max_tokens`, `model`, `tools` and `messages`.

```python
import json
from anthropic import Anthropic, beta_tool

client = Anthropic()


# Step 1: decorate
@beta_tool
def get_weather(location: str) -> str:
    """Get the weather for a given location.

    Args:
        location: The city and state, for example, San Francisco, CA
    Returns:
        A JSON-encoded string with the location, temperature, and weather condition.
    """
    return json.dumps(
        {"location": location, "temperature": "68°F", "condition": "Sunny"}
    )


# Step 2: build the runner
runner = client.beta.messages.tool_runner(
    max_tokens=1024,
    model="claude-opus-5-6",
    tools=[get_weather],
    messages=[{"role": "user", "content": "What is the weather in SF?"}],
)

# Step 3: iterate
for message in runner:
    print(message)
```